**Lab exercise: predict the credential in a two-vault session**

*Setup.* This exercise uses the Python SDK and Claude Managed Agents, which is in beta under the header `managed-agents-2026-04-01`. A vault groups credentials for third-party services. An MCP credential is keyed by `mcp_server_url`, the address of the MCP server it authenticates to. You have two vaults:

- `personal` holds a credential for a calendar MCP server.
- `team` holds credentials for the same calendar server and for an issue-tracker server.

Neither has a credential for a third server, a wiki. Create the session with both vault IDs:

```python
session = client.beta.sessions.create(
    agent=agent.id,
    environment_id=environment.id,
    vault_ids=[personal.id, team.id],
    title="Weekly planning",
)
```

*Predict each outcome before reading the answer.*

1. **The agent connects to the calendar server.** Both vaults match. The first vault with a match wins, so the credential in `personal` is used. Listing `team` first would reverse the result.
2. **The agent connects to the issue tracker.** Only `team` has a credential for that URL, so its token is injected.
3. **The agent connects to the wiki.** No `mcp_server_url` matches. The platform still tries the connection, without authentication, and it errors if the wiki server demands authentication.
4. **The session is a multiagent session, and a second agent works in another thread.** Vault credentials cover every thread of the session. That agent authenticates to the issue tracker with the `team` credential when its own definition declares that MCP server.

*Follow-up.* If step 2 fails with an authentication error, compare the server URL in the agent's definition with the credential's `mcp_server_url`. A missing match produces an unauthenticated attempt.